**Four misconceptions about prompt caching and operator instructions in the Claude API**

The Claude API caches a prompt by prefix: the cache key comes from the exact bytes up to each `cache_control` breakpoint, and a change invalidates everything after it.

*"The breakpoint always goes at the end of the prompt."* That fails when requests share a fixed preamble and close with a different question each time. A marker after the question makes every request write a cache entry of its own, and no request ever reads one. The marker belongs where the shared portion ends.

*"A small edit to `system` costs only a small amount of cache."* Top-level `system` is rendered ahead of all of `messages`. Editing it partway through a conversation changes the prefix in front of the whole history, so each cached turn is processed again uncached. On supported models and platforms, a `{"role": "system", "content": "..."}` entry appended to `messages[]` avoids this, with no beta header.

*"A `<system-reminder>` block is just as good as a system message."* The term refers to operator text embedded in a user turn. For caching, the two are equivalent. For security they are not: whatever can write to user-visible input can forge text in user or tool content, whereas `role: "system"` is the non-spoofable operator channel and the prompt-injection-safe option.

*"Send the system message and fall back if the request errors."* Support should be settled before sending, using the model ID and the platform. Claude Sonnet 5 is one model without the feature, and top-level `system` is where its operator instructions go. The general fallback where these messages are unsupported is a `<system-reminder>` block in a user turn, with the forgery risk described above.